**Trusting an internal CA under TLS termination in srt**

Variables such as `SSL_CERT_FILE` and `GIT_SSL_CAINFO`, as set by Anthropic Sandbox Runtime (srt), take the place of a tool's own trust settings. An internal mTLS CA absent from srt's bundle therefore leaves its hosts unverifiable. Extra PEM files such as `/etc/internal-mtls-roots.pem` can be added behind the MITM CA and host roots. srt takes just their `CERTIFICATE` blocks, so the sandbox never sees a private key stored in the same file, and it passes over files that are absent, unreadable or without a certificate, so paths that exist on only some hosts can be listed. The setting is `network.tlsTerminate.extraCaCertPaths`.